The import procedure of the Anthropic Terraform provider also repairs state after a failed create or an interrupted apply. Write an `import` block with the leftover object's import ID, shown on the resource's Terraform Registry reference page:

```hcl
import {
  to = anthropic_workspace.research
  id = "wrkspc_01AbCdEf23GhIj"
}
```

```bash
terraform plan -generate-config-out=generated.tf
```

Fill in what `generated.tf` lacks, such as secrets, skill files and sensitive URLs. Check the result with `terraform plan`, then finish with `terraform apply`. Skipping the import lets the next apply duplicate the object or fail.